A warehouse robotics vendor copies its settings into release 0.20.0 of self-hosted Claude Managed Agents on Kubernetes, and the new server refuses to come up. Access there is governed by the vendor's own authorization service (a policy engine) instead of the built-in roles, and a proxy sits in front of that service.

The copied settings still name the old authorizer version. In the new release's settings, which are `server.config` on Kubernetes, `auth.server/authorizer@v1` must become `auth.server/authorizer@v2`. Release 0.20.0 won't start with `@v1`. The edit belongs only in the new files, because the old release accepts nothing except `@v1`.

The proxy needs a look too. If the authorization service or its proxy checks the `X-Cma-Extension-Interface` header, it should accept both versions, and that update is meant to happen before the servers are upgraded.